**A 400 error from a missing issuer or service account**

When an attempt to create a Claude API federation rule comes back with HTTP 400, one possible cause is a reference to something that does not exist in your organization. Create the federation issuer and the target service account first, in the organization that will own the rule, and only then send their IDs in `issuer_id` and `target`. The workspace you reference gets validated too. These checks are part of the beta Create Federation Rule endpoint, `POST /v1/organizations/federation_rules`.